# Worked example: one request to Claude, with a skill and a connector

Priya writes a weekly report for her team, always in the same format, from items in the team's issue tracker. She has added two things to Claude: a skill describing her report format and an MCP connector for the tracker. She asks, "Write this week's report from the issue tracker."

**1. The request reaches Claude.** Priya could send it in chat, Cowork, or Claude Code. The skill and the connector play the same roles in each.

**2. Claude reads the skill.** A skill consists of written instructions, optionally accompanied by scripts and reference files, and Claude loads it when the task calls for it. A request for the weekly report calls for Priya's report skill, so Claude reads her steps and format. This is the kind of job skills suit: getting Claude to follow your process, as with a release-note format or a contract checklist.

**3. Claude calls the connector.** The connector is a connection to an MCP server, which the issue tracker service runs so that Claude can reach it. Through it, Claude reads the week's items. Connectors aren't limited to reading; they let Claude act in the external service too, whether that service is an issue tracker, a calendar, a file store, or an internal API.

**4. Claude writes the report** from the tracker's data in the format the skill describes.

No plugin appears in these steps, because a plugin is optional. It is a package that could wrap Priya's skill and connector so that both come as one.